`policy-drafting`, a skill in Anthropic's employment-legal plugin (repository anthropics/claude-for-legal), lists paid leave and parental leave among the policy topics that commonly vary by jurisdiction. According to the skill, paid leave varies because state mandates, in CA, NY, CO, WA and others, come with different accrual rates, uses and carryover. Parental leave varies, it says, because state programs such as CA PFL and NY PFL (paid family leave) layer on top of FMLA, the Family and Medical Leave Act.